**How to check refusal coverage before a model version bump**

Suppose an app runs Claude Sonnet 5.5 and Claude Opus 5.5 through the Messages API on several clouds, and you plan to move to Claude Sonnet 5.6 and Claude Opus 5.6. The app handles classifier refusals, which are HTTP 200 responses with `stop_reason` equal to `refusal`, sent when a safety check declines a request. Confirm where each new model is listed for this feature.

1. **Record the starting point.** Claude Sonnet 5.5 and Claude Opus 5.5 are two of the four models on every platform's list, alongside Claude Opus 5 and Claude Haiku 5.5. That spans both Amazon Bedrock routes, Claude Platform on AWS, Claude Models on Google Cloud and Microsoft Foundry.
2. **Check Claude Sonnet 5.6.** It has one gap, Amazon Bedrock. Amazon Bedrock (bedrock-runtime), Claude Platform on AWS, Claude Models on Google Cloud and Microsoft Foundry, hosted on Anthropic or on Azure, all name it.
3. **Check Claude Opus 5.6.** It has two gaps, Amazon Bedrock and Microsoft Foundry (hosted on Azure). The platforms that list it are Amazon Bedrock (bedrock-runtime), Claude Platform on AWS, Claude Models on Google Cloud and Microsoft Foundry (hosted on Anthropic). Claude Fable 5.2 has the identical footprint, should you evaluate it too.
4. **Flag Amazon Bedrock.** It fails both checks because its list contains no 5.6 or 5.2 model. The eight that it names are Claude Haiku 5.5, Claude Sonnet 5.5, Claude Opus 5 and 5.5, Claude Mythos 5 and 5.1, and Claude Fable 5 and 5.1.